**Decision guide: is the Intuit Developer plugin the right fit?**

Intuit Developer, a plugin that can be added to Claude from the Claude marketplace on claude.com, is offered for building and testing integrations with Intuit APIs. Its listing states both what it is designed for and what it is not, and those statements answer most questions of fit.

*Is the goal to get an Intuit API integration set up?* This is the stated purpose. The plugin helps developers do that setup from an AI-enabled development environment, and it is designed for developer onboarding and API setup.

*Does the work involve setting up an app?* Three tools are named for apps: `Intuit_developer_app_create`, `Intuit_developer_app_read` and `Intuit_developer_app_update`.

*Is a test environment needed?* The plugin has four tools named for sandboxes, which are environments used for testing. They are `Intuit_developer_sandbox_list`, `Intuit_developer_sandbox_create`, `Intuit_developer_sandbox_reset` and `Intuit_developer_sandbox_delete`.

*Is the task to run QuickBooks business workflows?* That falls outside the design. The listing says that the plugin is not for managing QuickBooks business workflows.

*Does the task mean managing production accounting data?* The same exclusion applies, since the listing names production accounting data as something the plugin is not designed to manage.

A developer who is starting an integration and needs an app and a sandbox matches the intended use. Someone who wants to manage a company's live books in QuickBooks does not.